The Strand AI connector for Claude, which predicts spatial proteomics from H&E histology slides, provides ten tools. In alphabetical order they are `cancel_job`, `download_results`, `get_job`, `get_sample`, `list_markers`, `list_samples`, `segment_sample`, `submit_job`, `update_sample` and `upload_sample`. Five of the names refer to samples, three to jobs, one to markers and one to results.